**Troubleshooting Skills in the Claude Web and Desktop Apps**

Skills are folders of instructions, scripts, and resources that Claude loads to handle specialized tasks such as creating documents.

**Skills do not work at all.** No Claude plan excludes Skills, but they cannot function without Claude's secure sandboxed computing environment, which requires Code execution and file creation. Click your name in the lower left corner, open Settings > Capabilities, and confirm that this toggle is on.

**The Code execution and file creation toggle is missing.** This is expected on Team and Enterprise plans, where an organization Owner manages it in Organization settings. Enterprise members have no access to Skills until an Owner has enabled both Code execution and Skills there.

**One particular skill seems inactive.** Open Customize > Skills from the left sidebar and click the skill. The switch at the top of its page turns it on or off.

**A custom Skill made in a chat with Claude is not in the Skills list.** Add it manually. Download the file that Claude created, go to Customize > Skills, click Add, and then click Upload skill.

**Claude asks for permission while working on an uploaded file.** Working with uploaded .xlsx, .pptx, .docx, or .pdf files requires giving Claude access to external data sources. Toggle "Allow limited network access" on when prompted.

**The original file did not change.** In Chat, Claude does not edit an uploaded file in place. It works in a contained environment and produces a new version, which you can download or open in Drive.